`ZoomMtg.getAICompanionStatus()` is the Zoom Meeting Web SDK call that checks whether AI Companion, Zoom's set of AI meeting features such as summaries and transcripts, is available. This description comes from the AI Companion Integration guide in the partner-built Zoom plugin (anthropics/knowledge-work-plugins). The guide adds that meeting settings control the AI Companion features themselves, and that the SDK respects AI Companion settings at both the account level and the meeting level.

```javascript
const aiCompanionStatus = ZoomMtg.getAICompanionStatus();
```